An account executive dreads transferred chats, because she usually has to ask the buyer to repeat everything. She wonders whether a hand-off from an AI agent must work that way.

At Anthropic it works differently, according to Carl Johnson, a sales development leader there, writing on September 30, 2026. Anthropic runs a Claude-powered buying agent, a chat experience that helps prospects choose a plan. A rep who takes over from it starts the conversation already knowing three things: what the customer needs, what the customer has been told, and how Anthropic can best help them.

The mechanism is the hand-off itself. The customer describes what their team needs, and the agent asks follow-up questions and answers ones about pricing, security and data. For larger or more complex deals, it passes the buyer to a rep along with the full conversation details, and it explains why it is escalating.